**Lifetime ledger for MCP tunnel credentials**

Three durations appear when you deploy MCP tunnels on Claude Platform (research preview) with Docker Compose.

| Credential | Install path | Lifetime |
|---|---|---|
| Workload Identity Federation token | Programmatic access | 1 hour by default |
| Server certificate, `data/tls.crt` | Manual | 90 days |
| Self-signed CA, `data/ca.crt` | Manual | 3650 days |

**One hour.** The setup component authenticates through Workload Identity Federation. Those tokens are short-lived and expire on their own, so nothing is left to revoke after setup finishes.

**3650 days.** After `mkdir -p mcp-tunnel/{data,config}` and `cd mcp-tunnel`, the manual path creates the certificate authority (CA). Its extensions are spelled out so that it meets the certificate requirements whatever the distro's `openssl.cnf` defaults say.

```bash
openssl req -x509 -newkey rsa:2048 -nodes \
  -keyout data/ca.key -out data/ca.crt \
  -days 3650 -subj "/CN=mcp-tunnel-ca" \
  -addext "basicConstraints=critical,CA:TRUE" \
  -addext "keyUsage=critical,keyCertSign,cRLSign" \
  -addext "subjectKeyIdentifier=hash"
```

**90 days.** That CA signs the proxy's server certificate, whose Subject Alternative Name (SAN) must include the wildcard `*.<tunnel-domain>`. An extension file supplies it. Passing the file with `-extfile` works on OpenSSL 1.1.x, while `-copy_extensions` exists only in OpenSSL 3.0+.

```bash
cat > data/tls.ext <<EOF
subjectAltName = DNS:${TUNNEL_DOMAIN},DNS:*.${TUNNEL_DOMAIN}
authorityKeyIdentifier = keyid,issuer
extendedKeyUsage = serverAuth
EOF

openssl req -newkey rsa:2048 -nodes \
  -keyout data/tls.key -out /tmp/server.csr \
  -subj "/CN=${TUNNEL_DOMAIN}"
openssl x509 -req -in /tmp/server.csr \
  -CA data/ca.crt -CAkey data/ca.key -CAcreateserial \
  -out data/tls.crt -days 90 \
  -extfile data/tls.ext

chmod 644 data/tls.key
```

The final `chmod` is needed because the proxy runs as non-root UID 65532 and cannot open a host-owned file on the bind mount unless the world-read bit is set.